**`allowed_hosts` applies to listed agents' MCP servers**

`allowed_hosts` is checked against MCP server hosts when a Claude Managed Agents (beta) session is created in a `limited` environment. If a declared server's host isn't in it, creation fails with a 400 error. The check extends past the agent that the session runs, to every agent named in `subagents.predefined_agents` or `workflows.predefined_agents`. A researcher subagent that declares `https://api.githubcopilot.com/mcp/` is enough to trigger it when that host is absent. The check is skipped once `allow_mcp_servers` is `true` in the environment's networking.